**Someone told me the Vapi and Anthropic webinar says customer satisfaction scores have been stuck for ten years. Did it really claim that?**

It does. Among the things viewers will learn, the page for "Voice and Intelligence: Building the Human Interface for Customer Experience" lists why CSAT, meaning customer satisfaction score, "hasn't moved in a decade." The same item also promises to explain why voice is the highest-intent channel. Both points are assertions made by the webinar page, which presents them as topics for the on-demand conversation between Nikhil Gupta, CTO and Co-Founder of Vapi, and Marius Buleandra of Anthropic's Applied AI Team.